**Worked Example: Sorting Anthropic's Security Measures for Claude Consumer Data**

Anthropic protects the data of people on consumer plans (Claude Free, Pro and Max, including Claude Code used from those accounts) with a variety of industry-standard security measures. It publishes them in two groups, system security and organizational security. The published list is introduced as "including but not limited to," so it is not exhaustive.

Suppose a Claude Pro subscriber has jotted the measures down in no order and wants to put each one in Anthropic's grouping.

**Step 1: Collect the system security measures.** Six belong here:

- regular security monitoring and vulnerability checks
- up-to-date anti-malware protection
- secure remote access that requires multi-factor authentication
- strict password policies and unique login credentials
- mobile device management policies
- network segmentation

**Step 2: Collect the organizational security measures.** Five belong here:

- annual security and privacy training for all employees
- regular security assessments
- comprehensive system inventory management
- secure company device management policies
- employee access to systems based on the least privilege principle, meaning that access is limited to what the work requires

**Step 3: Check the look-alike pairs.** Device management appears in both groups: mobile device management policies are a system measure, while secure company device management policies are an organizational one. Two recurring activities are also easy to swap. Security monitoring and vulnerability checks sit under system security, and regular security assessments sit under organizational security. The word "system" can mislead as well, because system inventory management and least-privilege access to systems are both organizational measures.